Priya runs IT for a logistics firm whose software spending goes through Google Cloud. Staff keep asking for Claude in a desktop app, and finance wants the usage to show up in Google Cloud billing. She wonders whether both wishes can be met at once.

The offering that fits is Claude Models on Google Cloud (Anthropic managed). It is the Claude API, operated by Anthropic and billed through Google Cloud. If Priya's organization subscribes to the service, she can connect Claude Desktop on 3P, the desktop app configured for third-party inference, to one of the organization's Claude workspaces.

To do that, she opens **Developer > Configure Third-Party Inference…** in Claude Desktop. In the **Connection** section she sets **Inference provider** to **Claude Models on Google Cloud (Anthropic managed)** and fills in **Google Cloud project ID** and **Claude workspace ID**. She then sets **Credential kind** for her authentication method.